Sometimes a C# job should finish working on the current page of message batches before asking the Claude API for more. The Anthropic C# SDK leaves that step to the caller through a simple pattern: loop over the page's results, stop if no page remains, and otherwise replace the page variable with the following one.

```csharp
var page = await client.Messages.Batches.List();
while (true)
{
    foreach (var item in page.Items) { Console.WriteLine(item); }
    if (!page.HasNext()) { break; }
    page = await page.Next();
}
```

Those three steps map to the `Items` property, the `HasNext` method and the `Next` method.